A server, lab machine, or cluster sometimes goes missing from the list in Claude Science (beta), or quits responding after it was connected. One thing to verify is that the sign-in on that machine used the same Claude account and organization as yours. The other fix is to go back to the machine and repeat the **Add compute** command there.